Phone Plans is a tag in the Zoom Phone API that contains two operations, and both use the GET method. One, `listCallingPlans`, lists calling plans. The other, `listPhonePlans`, lists plan information. Neither path contains a path parameter. The tag and its two entries are recorded in the Phone reference of the Zoom plugin in Anthropic's knowledge-work-plugins GitHub repository.

```
GET /phone/calling_plans   listCallingPlans
GET /phone/plans           listPhonePlans
```